A help desk analyst named Jun is sorting tickets about the AI assistant in the company's Slack. One person mentioned it in a channel and got "Claude isn't available for organizations with restricted compliance settings." Others tried different actions and pasted messages with different openings but the same ending. Jun wonders whether these are separate bugs.

They share one cause. Claude Tag, which lets people mention Claude in Slack, isn't available to a Claude organization with a restricted compliance configuration, such as Zero Data Retention (ZDR). A channel mention gets the message above, and other Claude Tag actions in the same organization return similar messages that end with "not available for organizations with restricted compliance settings." Jun can group the tickets and check which Claude organization the workspace is paired to. If it's the intended one, no setting lifts the restriction, and questions go to the account team.